**The `user_id` path parameter of Get User**

`user_id` is the only path parameter of the Claude API's Get User endpoint, `GET /v1/organizations/users/{user_id}`, which is among the beta organization endpoints. Its type is string, and its value is the ID of the User to retrieve. The caller substitutes that ID for the `{user_id}` placeholder in the URL. For a member whose ID is `user_01WxYzAbCdEfGhJkMnPqRsTu`, the request path becomes:

```
/v1/organizations/users/user_01WxYzAbCdEfGhJkMnPqRsTu
```